# How to run a software project across several sessions with the memory tool

Claude's memory tool keeps files under `/memories` from one conversation to the next, with your application executing the file operations. When a coding project needs more than one agent session, arrange those files on purpose. Notes written ad hoc are replaced by a planned structure that lets each session resume from the last recorded state.

**Step 1: start with an initializer session.** Before any substantive work, the first session creates three things in memory:

- A progress log, which tracks what has been done and what comes next.
- A feature checklist, which defines the scope of work.
- A reference to any startup or initialization script that the project needs.

**Step 2: open each later session by reading.** A new session begins with those memory files. They restore the project's state, so the session neither explores the code base again nor retraces decisions already made.

**Step 3: take one feature at a time.** Written code does not count as a finished feature. The feature is marked complete only once end-to-end verification has confirmed that it works. The progress log stays accurate between sessions because of this rule.

**Step 4: update the log before stopping.** Ahead of the session's end, the progress log gets a record of what was completed and what remains, which gives the following session a correct starting point.

Steps 2 through 4 repeat for every session after the initializer.